Batch API pricing for recent Claude models, per MTok (million tokens), reflects the 50 percent discount for asynchronous processing:

| Models | Input | Output |
| --- | --- | --- |
| Claude Fable 5.2, Mythos 5.2 | $4 | $20 |
| Claude Opus 5.6, Opus 5.5 | $2 | $10 |
| Claude Sonnet 5.6, Sonnet 5.5, Sonnet 5 | $1 | $5 |

Claude Mythos 5.2 has limited availability. Only organizations verified through one of Anthropic's verification programs, such as the Cyber Verification Program, can use it.